**Two kinds of session that stay uncapped for good**

Some Claude Managed Agents (beta) sessions can never be given a cost cap: those created without one, and those that had one until it was removed. The same rule explains both cases. An update with a non-null `budget` is accepted only on a session that currently has a budget. Anyone who may want to limit or adjust a session's spending later should therefore set the budget at creation, and should change the cap by replacing `max_list_cost` (in cents, "500" being $5) instead of nulling it.